Setup h and Run min/pc, on the internal sheet of the quote-build skill in Claude for Manufacturing, give an operation's setup hours and run minutes per piece. Each is shown as low / expected / high, with the source of every bound. Two further columns compare sources of hours, called rungs. Other rungs lists each rung that was not used as the basis, with its setup, its run and its variance against the basis. Variance drivers names what causes the gaps and tags any assumed plant values.